Deciding where a customer's first message should go becomes useful once a Claude-powered support agent covers an extremely wide spread of tasks. A developer can add a dedicated step that examines the opening query and directs it onward. The trade-off is speed, because the step calls Claude one additional time, which can raise latency. That routing step is a separate intent classifier.